The dispatcher's `run_tool` function in a home-cleaning marketplace touches several backends, and any of them may throw. The developer wants one place where every outcome becomes something Claude can read.

In a Python agentic loop on the Claude API (a loop that runs the tools Claude requests and feeds back the results), that place is a `try/except Exception as exc` around each execution:

```python
for block in response.content:
    if block.type == "tool_use":
        try:
            result = run_tool(block.name, block.input)
            tool_results.append(
                {
                    "type": "tool_result",
                    "tool_use_id": block.id,
                    "content": json.dumps(result),
                }
            )
        except Exception as exc:
            tool_results.append(
                {
                    "type": "tool_result",
                    "tool_use_id": block.id,
                    "content": str(exc),
                    "is_error": True,
                }
            )
```

A successful call is serialized with `json.dumps(result)`. A failed call sends the exception's message through `str(exc)` and adds `"is_error": True`. Because the `try` sits inside the `for`, each requested call produces its own entry, tied to its request by `block.id`.